The metadata of a bakery chain's identity provider lists its token URL on an internal host with the path `/oauth/token`. The developer of the recipe-costing MCP server would like to paste it as is into the Claude Enterprise connector form.

**Tunnel OAuth configuration**, the connector setting for OAuth through an MCP tunnel, expects a different host. **Token endpoint** is normally the tunnel hostname of the authorization server's route plus the path copied unchanged, as in `https://auth.abc123.tunnel.anthropic.com/oauth/token`. **Registration endpoint** takes the same kind of URL. One alternative exists for both fields: a public `https://` URL that Claude can reach, with the same scheme, host, and port as **Authorization endpoint**. The fields accept only URLs on that origin or under `tunnel.anthropic.com`, because Claude sends the token exchange and the client credentials to them. A wrong value means removing the connector and adding it again.